A misspelled name is enough to fail a mid-conversation tool change, the Claude Messages API beta for offering and withdrawing tools between turns. If `tools` declares `get_weather` and a `tool_removal` block references `get_wether`, the request returns a 400 error because that name is undeclared. An undeclared name referenced from a `tool_addition` block fails the same way. Code running against the Claude API can recognize the case by reading `error.details.error_code`, which is set to `tool_reference_unresolved`.